A retailer's store laptops update at different times. The developer who wrote the inventory connector's token script gave it a fallback: when nobody says which warehouse to use, it picks the first one. On some laptops it now quietly picks the wrong warehouse.

The cause lies in how Claude Desktop on 3P passes arguments. In a `managedMcpServers` entry, which configures one MCP server, `headersHelper` names the executable that prints HTTP headers as JSON, and `headersHelperArgs` lists its arguments. An app version that does not know `headersHelperArgs` passes no arguments at all. The script should therefore fail when a needed argument is missing:

```sh
#!/bin/sh
if [ -z "$1" ]; then
  echo "warehouse argument missing" >&2
  exit 1
fi
printf '{"X-Warehouse": "%s"}\n' "$1"
```

With `"headersHelperArgs": ["east"]`, a version that knows the setting supplies `east`, and on one that does not, the script stops instead of guessing.